**`claude_directory_domain_*` activity types**

`claude_directory_domain_added`, `claude_directory_domain_checked` and `claude_directory_domain_removed` are Compliance API activity types listed by `GET /v1/compliance/activities`. They mean, in order, that an organization added a domain name it intends to prove it controls, that a check of that control was made, and that the organization removed the name. These domains are separate from the organization's email domains. The removal type is also recorded when an organization re-adds a name it did not prove in the time allowed, and an added record for the same name follows just after.